**Is it safe to retry adding a credential to a Claude Tag Bundle after a 5xx? I believe it is, but I'd like to confirm. Also, does the call check that my secret works?**

Your belief is correct. The Create Bundle Credential request (`POST /v1/organizations/claude_tag/bundles/{bundle_id}/credentials`) in Anthropic's beta organization API can be sent again after a timeout or a 5xx. If the credential was already stored, the repeat returns 409.

The call does not check the secret, which is not tried against the service. A successful response therefore says nothing about whether the service accepts it. No response returns the secret either.